One small function in a music theory tutor turns source positions into labels for students. It adds 1 to every start and prints every end unchanged. Labels for the exercise list look right, but a passage on page 5 of the PDF harmony textbook appears as "6 to 6".

The positions come from Claude API citations on the Messages API, which follow two rules. First, the end value is exclusive for every location type: it points just past the cited material. Second, the starting base varies. Character indices (plain text documents) and block indices (custom content documents, which are developer-supplied lists of blocks) count from 0, whereas PDF page numbers count from 1.

Page 5 therefore arrives as `start_page_number` 5 and `end_page_number` 6, and the first custom block as `start_block_index` 0 and `end_block_index` 1. For pages, the function should keep the start and subtract 1 from the end.